**Sending test traffic to check an EFS setup**

*To test our Enterprise Frontier Safeguards setup, can I fire any junk prompts at it? They're only tests, so I assume they aren't tied to the customer.*

They are tied to the customer. When your platform holds the bucket, you verify Enterprise Frontier Safeguards (EFS) by sending test requests through the workspace with EFS on, with the customer's user profile ID in the `anthropic-user-profile-id` header. Anthropic attributes those requests to the customer whose ID they carry, which is why the content has to be harmless. After sending them, watch your bucket for new objects under `slab/` or `safeguards-data/slab/`. If another workspace already sends data to that bucket, a different check applies.